# Timeline: retirements of Claude 2 and Claude 3-era models

This timeline covers selected older Claude models on Anthropic-operated platforms, including the Claude API. Deprecation is the notice that a model is no longer recommended. Retirement is the later date when the model becomes unavailable and requests to it fail.

- **January 21, 2025:** Claude 2 (`claude-2.0`), Claude 2.1 (`claude-2.1`), and Claude Sonnet 3 (`claude-3-sonnet-20240229`) are deprecated.
- **June 30, 2025:** Claude Opus 3 (`claude-3-opus-20240229`) is deprecated.
- **July 21, 2025:** Claude 2, Claude 2.1, and Claude Sonnet 3 are retired.
- **August 13, 2025:** Both Claude Sonnet 3.5 models, `claude-3-5-sonnet-20240620` and `claude-3-5-sonnet-20241022`, are deprecated.
- **October 28, 2025:** The two Claude Sonnet 3.5 models are retired.
- **December 19, 2025:** Claude Haiku 3.5 (`claude-3-5-haiku-20241022`) is deprecated.
- **January 5, 2026:** Claude Opus 3 is retired.
- **February 19, 2026:** Claude Haiku 3.5 is retired. On the same day, Claude Haiku 3 (`claude-3-haiku-20240307`) is deprecated.
- **April 20, 2026:** Claude Haiku 3 is retired.

The order does not always follow version numbers. Claude Haiku 3.5 was retired before Claude Haiku 3, and Claude Sonnet 3.5 was retired before Claude Opus 3 even though its deprecation came later.

Code that still names one of these models has one of three recommended destinations. `claude-opus-4-8` replaces Claude 2, Claude 2.1, and Claude Opus 3. `claude-sonnet-5-5` replaces Claude Sonnet 3 and both Claude Sonnet 3.5 models. `claude-haiku-4-5-20251001` replaces Claude Haiku 3 and Claude Haiku 3.5.

Partner-operated platforms, Amazon Bedrock and Claude Models on Google Cloud (Google managed), keep their own schedules, so a model's status and dates can differ there.